**Finding out who received a colleague's Plugin**

Priya administers Claude for a logistics company. A dispatcher built a Plugin in claude.ai that is now spreading across teams, and Priya has been asking around to learn who was given it. The Claude Plugins API, available to Claude Enterprise organizations only, answers this directly. Its List Plugin Shares endpoint returns the shares that the owner of a member-owned Plugin has given:

```
GET /v1/organizations/plugins/{plugin_id}/shares
```

She fills in `plugin_id` with the Plugin's ID, which carries the prefix `plugin_`, as in `plugin_01JyHfbRkZvD1gW7oTqXc3Ne`. Each share goes to one of three audiences: every member of the organization, one RBAC Group, or one member. The list is ordered with the most recently granted share first, so the dispatcher's latest grant appears at the top.